Unversioned names for the Qt5 shared libraries, ending in `.so` rather than `.so.5`, are created before anything is compiled in the Zoom plugin's Video SDK session-join example for Linux. Inside `lib`, the expression `${lib%.5}` strips the version suffix and `ln -sf` makes the symlink:

```bash
for lib in libQt5*.so.5; do ln -sf $lib ${lib%.5}; done
```

Those libraries first reach `lib` through a recursive copy from the SDK's samples folder, `cp -r samples/qt_libs/Qt/lib/* lib/`. Both commands make up the "Copy Qt5 libraries and create symlinks" step of that example, which ships in the partner-built Zoom plugin in Anthropic's knowledge-work-plugins repository.